A vineyard's irrigation assistant calls a soil-moisture tool and a forecast tool, then schedules watering. When a reading comes back wetter than expected, the developer wants the assistant to reconsider before it makes the next call. The app runs on Claude Models on Google Cloud (Google managed).

Interleaved thinking fits: it is thinking between tool calls, so each step builds on the last result. On this platform it is available through the Messages API, on by default as part of adaptive thinking, on these models:

* Claude Fable 5.2, 5.1 and 5
* Claude Mythos 5.2, 5.1 and 5
* Claude Opus 5.6, 5.5, 5, 4.8, 4.7 and 4.6
* Claude Sonnet 5.6, 5.5, 5 and 4.6
* Claude Haiku 5.5

The developer chooses one of them, such as Claude Sonnet 5.6, and needs no beta header. Claude Opus 4.5 and Claude Haiku 4.5 are in beta here instead.